**Installing a Claude Code plugin straight from a git repository**

Starting with Claude Code v2.1.337, a plugin that lives in a git repository can be installed by typing the repository's address in an interactive terminal session. The plugin lands at user scope. A repository containing more than one plugin gets you a list of plugin names rather than an install. Seeing `Marketplace "<name>" not found` is what happens when you give a path in place of a git address. The command is `/plugin install` with the address as its argument:

```text
/plugin install <git address>
```